**Q: A colleague told me the Pitch Agent's table rules require striped rows. Is that so, and which rows get special styling?**

Striping is optional. The pitch-deck skill's `formatting-standards.md`, in the Pitch Agent plugin of Anthropic's anthropics/financial-services repository, says that light shading on alternate rows improves readability but lists it as an optional step. Two rows do get specific styling. The header row takes bold text, a shaded background in the template's brand color and a contrasting text color for readability. The summary or total row takes bold text, a heavier top border that acts as a separator line, and distinct background shading.